Hannah administers Claude for a nonprofit. Her Python script already prints the spending caps that have been configured, but her director asks for the ones in effect, and Hannah has been piecing that answer together by hand.

The Anthropic Python SDK has a separate beta sub-resource named `effective`, nested under spend limits, with a single `list` method:

```python
summaries = client.beta.organization.spend_limits.effective.list(**params)
```

`client` is the SDK client and `params` holds the request parameters. The call goes out as GET /v1/organizations/spend_limits/effective and comes back as `SyncPageCursor[BetaSpendSummary]`, a page object whose items are `BetaSpendSummary` values.

That item type differs from the one Hannah's existing call returns. `client.beta.organization.spend_limits.list(**params)` yields `SyncPageCursor[BetaSpendLimit]`, so code she wrote for `BetaSpendLimit` should be checked before she reuses it on `BetaSpendSummary`.